A private equity associate has received a seller's long memorandum and pulled the company's filings. She wants the information from both gathered into one pack. Her friend at an advisory firm has the opposite task: he must write such a memorandum for a client. They wonder whether they need the same tool.

They need two different skills from the Investment Banking Plugin, in Anthropic's `anthropics/financial-services` repository. The memorandum is a CIM, short for Confidential Information Memorandum.

The **datapack-builder** skill builds data packs from CIMs and filings, so the CIM is one of its inputs. That suits the associate. The **cim-builder** skill drafts Confidential Information Memorandums, so the CIM is its output. That suits her friend. Both skills are listed in the plugin's Deal Materials category. Under the repository's terms, each of them remains responsible for verifying what comes out.